**To verify a Zoom webhook I need two headers, the signature and a timestamp. Have I got that right?**

Yes. A Zoom webhook request carries its signature in the `x-zm-signature` header and its timestamp in the `x-zm-request-timestamp` header, and verification needs both. The Express.js example in the Zoom plugin's `setup-zoom-webhooks` skill (anthropics/knowledge-work-plugins) reads them like this:

```javascript
const signature = req.headers['x-zm-signature'];
const timestamp = req.headers['x-zm-request-timestamp'];
```

Each plays a different part. The timestamp goes into the string that the receiver hashes, `v0:{timestamp}:{body}`, and the signature is the value that the resulting hash is compared against. Without the timestamp the receiver cannot rebuild the signed string, and without the signature there is nothing to check it against.